A team that already built its brand's design systems at claude.ai/design does not need each member to move them over, and it does not need to wait for an organization owner. A single person, owner or not, can bring them into Claude for the whole organization by starting the migration on the Artifacts page. Nothing happens to the original design systems during the move. Staying put is not a lasting option, though, because standalone Claude Design is being closed. Design systems in Claude are a beta feature for Pro, Max, Ultra, Team and Enterprise, and the Free plan lacks them.